**`status: "running"` must be on the first result**

`status: "running"` makes a tool call async on the Claude Messages API, and it has to be on the call's first `tool_result`:

```json
{ "type": "tool_result", "tool_use_id": "toolu_01", "status": "running", "content": "Still running. Job ID job_17." }
```

Removing the `status` field from this block turns it into a final result, although its text is unchanged. The call then accepts no late results, the later `tool_result` blocks that async tools use to deliver output.